# Moving Claude Desktop data between computers in Claude for Government

Claude for Government has an optional setting named "Export and import between computers". It is off by default. When an administrator turns it on, members can carry their Claude Desktop data to a new computer by exporting a zip file on the old machine and importing that file on the new one. The archive holds data such as chats, Cowork tasks, files, projects, and memory.

Three properties of the file are worth knowing before the setting is enabled. The zip is not encrypted. The member, rather than the administrator, chooses where to save it. It also does not pass through the Claude for Government service on its way from one computer to the other.

The file is labeled with its origin. A tenant is an agency's Claude for Government deployment, and each exported zip carries the tenant's ID as a label. During import, that ID is checked against the tenant that the member is signed in to. The label identifies the tenant and does not encrypt the contents.

Two conditions apply to the computers themselves. Both need an up-to-date Claude Desktop, and both must run the same operating system. A member who is replacing one Windows computer with another meets the second condition, while a member who is moving from Windows to macOS does not.